# Questions and answers about Claude Code worktree messages

A worktree is a separate git working directory that Claude Code uses to isolate a session or subagent from the main checkout.

**What does `Refusing to use <path> as an isolation worktree` mean?**
Claude Code inspected the directory's git identity before adopting it as an isolated checkout and declined it. You can see this with a new worktree, with an existing one being entered, or with one reused from an earlier run, because the check covers all three.

**The message says `launch from the parent checkout`. Is my worktree broken?**
No. That ending, like `Run the resume from the project checkout`, means you started Claude Code from inside the worktree. Launch from the main checkout; recreation isn't needed.

**I moved my project and now see `is a leftover worktree`. Why?**
Git associates the directory for that worktree name with another location, which can follow a copy or move. The error `belongs to a different repository` has the same meaning. Use a different worktree name.

**How do I get past `This repository is a partial clone`?**
Some git objects that the worktree's starting commit needs couldn't be fetched. Perform the step given in the message's sentence ending in `try again`. From that same shell, run `claude --worktree`, or start `claude` and ask again.

**Can a stray `.git` file cause the `could not be resolved` ending?**
It did before Claude Code v2.1.302, with git 2.56 or later, when the `<path>` after `the protected checkout` held a `.git` file whose `gitdir:` path didn't lead to a valid git repository. Update Claude Code and retry. If the `gitdir:` path no longer exists, deleting the `.git` file and retrying also works.